**I picked the 30-day option in the Claude Console, hit Save, closed a popup, and retention still seems off. What did I miss?**

Probably the terms in that popup. Retention for a workspace starts only after you accept them. For an organization with legacy zero data retention (Legacy ZDR), the full sequence is:

1. Open `platform.claude.com/data-controls/retention`.
2. Choose the workspace from the dropdown at the top of the page.
3. Select **Standard data retention** (named **Anthropic managed** in some organizations) and click **Save**.
4. Review and accept the data retention terms in the confirmation dialog.

One warning before you accept: if your Business Associate Agreement (BAA) covers protected health information (PHI) only when you use ZDR, don't send PHI through a workspace that has 30-day retention.